**Questions and Answers: Preferred Claude Service Partners**

**Which firms appear in the Preferred tier?**
On the Service partners page of the Claude marketplace, the Preferred partners shown include Aivar Innovations Private Limited, Bounteous, Caylent, CI&T, Classmethod and Entelect.

**Which one names regulated industries?**
Aivar Innovations does. It describes itself as a co-build AI studio that moves enterprises from pilots to production. Its listing covers governed agentic systems, enterprise AI and cloud-native platforms with built-in compliance for BFSI (banking, financial services and insurance), healthcare and other regulated industries.

**What credentials does Caylent cite?**
Caylent says it holds three: AWS Premier Tier Services Partner, Anthropic Preferred Services Partner and AWS Managed Services Provider. It states that it combines Anthropic and AWS (Amazon Web Services) expertise with proprietary accelerators and an agentic delivery system.

**Is any of these firms also labelled a reseller?**
Yes, Classmethod is listed as both Preferred and Reseller. It is a Japanese cloud integrator with expertise in AWS, big data, mobile and AI, and it delivers consulting, design and development.

**How large do Bounteous and CI&T say they are?**
Bounteous, which calls itself a global AI services firm, reports more than 5,000 team members. CI&T cites 8,000+ employees, 25+ countries, 100+ major companies served and 30+ years of experience.

**Whom does Entelect help?**
Entelect works with CIOs (chief information officers) and technology leaders, helping them set up the strategy, governance and implementation of AI applied engineering in their teams.